Enterprise Frontier Safeguards (EFS, in beta) and the Cyber Verification Program can be used together. That compatibility does not extend to every program, because some Anthropic access programs can't be combined with EFS. A company should tell its Anthropic account team or Anthropic support which programs its organizations use.